Numbers Game – Square, a Claude marketplace plugin for accounting firms, books a month's Square sales as a summary journal, with one journal per Square location. The journal covers card and cash takings, gift cards, tips, sales tax, refunds and discounts. Each category is booked to the income account that the firm chose. According to the plugin's listing, Claude shows the journal first and posts only the journal that the user was shown.